Before launching a wedding planner's vendor directory, its PHP developer wants to know which field rules reach Claude's side and which stay in the application. One rule demands at least two sample photos per vendor.

The directory uses structured outputs, Claude Platform's feature for schema-shaped JSON, through the Claude PHP SDK's `#[Constrained]` attribute. Five arguments of that attribute are API-enforced, meaning they are sent in the schema: `description`, `format`, `const`, `itemClass` and `minItems`.

The last one has a limit, since `minItems` works only with 0 or 1. The API can therefore require that the photo list is not empty, but a minimum of two cannot be expressed that way.

```php
#[Constrained(description: 'Portfolio photos', itemClass: Photo::class, minItems: 1)]
public array $photos;
```

Here `Photo` is a class implementing `StructuredOutputModel`. By contrast, `minimum`, `maximum`, `multipleOf`, `minLength` and `maxLength` are left out of the sent schema and checked by the SDK.